**Can the Scriptivox plugin for Claude only start a meeting recording? I figured cancelling a scheduled one, or setting up anything automated, isn't something it has tools for.**

It has tools for both. Scriptivox can send a bot to record a Zoom, Google Meet, Teams or Webex call, and the plugin's meeting tools include `open_meeting_bot`, `list_scheduled_meetings`, `cancel_scheduled_bot` and `get_meeting_participants`. Cancelling a scheduled bot therefore has a tool of its own. On the automation side, the Claude marketplace listing names `create_automation`, `list_automations` and `get_automation_run`. How much Claude may do is something you choose when you connect your Scriptivox account.